**Get a Dream: `GET /v1/dreams/{dream_id}`**

Get a Dream is the Claude API endpoint that retrieves a single dream by its ID. A dream is an asynchronous job that reads a memory store and past sessions and writes a reorganized version of the store. Calling `GET /v1/dreams/{dream_id}` lets you check three things: the dream's status, its output memory store and its token usage. It is the call to repeat when polling a running dream. The endpoint is part of the Dreams API, which is in research preview.